**Memo to a new teammate: learn to read the raw tool loop**

Our service talks to the Claude Messages API with hand-built JSON. Reading the request and response bodies field by field matters in two cases: calling the API without an SDK, as we do, and debugging what code really sends. Start with the shape of a single tool call.

Anthropic's weather example uses `claude-opus-5-6`, and its two responses look quite different. The first has a `thinking` block and a `tool_use` block (Claude's request to run a tool), nothing else, and ends with `stop_reason: "tool_use"`. The second has a lone `text` block and ends with `stop_reason: "end_turn"`:

```json
{
  "role": "assistant",
  "content": [{ "type": "text", "text": "Bring a windbreaker, sunglasses, and water." }],
  "stop_reason": "end_turn"
}
```

That excerpt omits `id`, `model` and `usage`.

Between those responses sits the request that we assemble. After one tool call, count three entries in its `messages` array and check their order:

1. `user`: the question as first asked.
2. `assistant`: the `content` of the first response.
3. `user`: the `tool_result` block with the tool's output.

You may be asked where this pattern runs. The tool loop with thinking is stable on the Claude API, Amazon Bedrock, Amazon Bedrock (bedrock-runtime), Claude Platform on AWS, Claude Models on Google Cloud (Anthropic managed), Claude Models on Google Cloud (Google managed) and Microsoft Foundry.